**Service account (Claude API)**

A service account in the Claude API is a named non-human identity within the caller's organization. It is a pure identity, made up of a name plus an organization. Authorization lives on whatever references the service account, meaning federation rules. In API responses, such as the one from the beta Update Service Account endpoint, a service account is represented by a `BetaServiceAccount` object, for example one named `ci-deploy-bot`.